**Our service calls Claude on several clouds through one wrapper. Can I write a single test that sends a bogus user profile ID and expects every platform to reject it?**

A single expectation won't hold, because the cloud platforms that offer Claude handle the user profile ID (the value that attributes a request to one of your end customers) differently. Only some of them check the ID on every request. Claude Models on Google Cloud (Google managed) and Amazon Bedrock, for instance, return a `400` for a malformed ID (on Bedrock, on the requests that can carry one), but a successful response there doesn't confirm that the ID matches one of your user profiles. Write the expected result per platform.